Before building a geography flashcard app, a teacher who codes in PHP wants a smoke test: put one question to Claude from the command line and see the answer printed.

With Anthropic's PHP SDK, that takes a `messages->create()` call and a short loop. The reply's `content` is an array of blocks of different types, so the loop prints only those whose type is `text`.

```php
use Anthropic\Client;

$client = new Client();

$message = $client->messages->create(
    model: 'claude-opus-5-6',
    maxTokens: 16000,
    messages: [
        ['role' => 'user', 'content' => 'What is the capital of France?'],
    ],
);

foreach ($message->content as $block) {
    if ($block->type === 'text') {
        echo $block->text;
    }
}
```

The request goes to Claude Opus 5.6, and `new Client()` picks up `ANTHROPIC_API_KEY` or another configured credential. As written, every text block is printed. Adding `break;` right after the `echo` stops at the first one.